At the start of her shift, a security analyst faces a queue of findings in Sumo Logic. She wants to see the most serious ones first, look closely at one, hand it to a teammate and mark where it stands.

The Cloud SIEM capability of the Sumo Logic plugin for Claude handles each step. In Cloud SIEM these findings are security insights, and the plugin lists and investigates them by severity, entity or status. It also updates an insight's status and its assignee. Five tools do the work:

```
insights___getAllInsights
insights___getInsight
insights___getInsights
insights___updateInsightStatus
insights___updateInsightAssignee
```

The three `get` tools retrieve insights. `insights___updateInsightAssignee` changes who owns an insight, and `insights___updateInsightStatus` changes its status. She can ask Claude for all of this in natural language.